**Q: I believe unfinished steps in a math-olympiad revision are flagged right inside the proof text instead of being listed at the end. Have I got that right?**

You have. The math-olympiad skill in anthropics/claude-plugins-official launches a reviser agent to repair a proof after a verifier finds a hole, and the reviser's prompt includes this instruction:

```
For any step you cannot fully close, mark it inline: [GAP: specific description of what remains]. Gaps in the proof text, not in a separate list — they're greppable and the next reviser knows exactly where to look.
```

The prompt gives two reasons for the inline marker. The gaps can be found by a text search, and the next reviser in the cycle can see the exact place in the argument where work remains.